**Claude Code plugin directory layout**

A Claude Code plugin directory can include six kinds of entries. `.claude-plugin/plugin.json` is the optional manifest. `skills/` holds Agent Skills, `commands/` holds skills written as flat `.md` files, and `agents/` holds custom agents. `hooks/` contains event handlers in `hooks.json`. The `.mcp.json` file, placed at the plugin root, defines MCP (Model Context Protocol) servers. New plugins should put skills in `skills/` rather than `commands/`.

```text
my-plugin/
├── .claude-plugin/
│   └── plugin.json
├── skills/
│   └── my-skill/
│       └── SKILL.md
├── commands/
│   └── custom-cmd.md
├── agents/
│   └── specialist.md
├── hooks/
│   └── hooks.json
└── .mcp.json
```